Claude can build an event tracker from email threads once the user's Gmail is connected. It searches the inbox for confirmation emails, reads through each response to locate the details the user asked for, such as dates, locations and logistics, and arranges all of the answers in a spreadsheet. Claude Academy lists this use case, titled "Turn emails into an event tracker", as taking about 15 minutes.